Dmitri's code editor plugin has to connect to Model Context Protocol (MCP) servers old and new, so he made it dual-era: it supports modern versions (revision `2026-07-28` and later, with per-request `_meta`) and legacy versions (`2025-11-25` and earlier, with the `initialize` handshake). Testing against a brand-new, modern-only server, he wants to know which replies mean that the plugin should not drop to the old handshake.

This pairing works, and the client stays modern. On stdio, the plugin probes with `server/discover` and receives either a `DiscoverResult` or an `UnsupportedProtocolVersionError`. On HTTP, its first modern request either succeeds or returns a modern error. A recognized modern error identifies a modern server, so on a version mismatch the plugin retries with a supported version instead of sending `initialize`.